**Our AWS organization needs the eligibility list. What are the options?**

*We run on Claude Platform on AWS and offer Enterprise Frontier Safeguards to customers. Someone said we need "the eligibility list." How does it reach us?*

There are two routes, and they are the same on Claude Models on Google Cloud (Anthropic managed). The first is an API download, made from a Claude Platform organization that meets two conditions: it is approved to offer Enterprise Frontier Safeguards (EFS), and it has accepted the EFS terms. The second is to have your Anthropic account team send you the file. If your company has no Claude Platform organization that satisfies both conditions, ask the team for the file.